**Where unstructured tool output goes in MCP sampling**

A tool used in Model Context Protocol (MCP) sampling may produce text, an image, audio, a resource link or an embedded resource. Such unstructured output is reported as an array of `ContentBlock` items, laid out exactly as in `CallToolResult.content`:

```json
"content": [{ "type": "text", "text": "Weather in Paris: 18°C, partly cloudy" }]
```

The array is the `content` field of `ToolResultContent`. That interface was deprecated in protocol version 2026-07-28 under SEP-2577, and the specification keeps it for no less than twelve months.